**Mid-conversation system messages for policy changes and per-turn context**

Mid-conversation system messages, `role: "system"` entries appended to `messages` in the Claude Messages API on supported models such as Claude Opus 5.6, fit two common needs. The first is a policy or persona change in a long session, for instance "from now on, write all SQL as parameterized queries" after dozens of cached turns. The second is per-turn context that needs system-level weight yet changes too often for the cached prefix: a freshness note, a session deadline or a tool-availability change.